Two meal-kit companies dominate the market that Aiko's startup hopes to enter. For an investor meeting, she wants to explain how their advertising differs: who runs more ads, whose ads stay up longer, and what each one emphasizes.

That comparison is the purpose of `brand-vs-brand`, one of the items in the AdWhispr Ads & Marketing Agent plugin in the Claude marketplace. The listing says it puts two brands' ad strategies side by side on four measures: ad volume, longevity, format mix, and the angles each brand leans on. Among the cases it is meant for are a user naming two competitors and a user asking how two brands compare. Aiko names the two meal-kit companies in chat. Volume speaks to who runs more, longevity to how long ads last, format mix to the kinds of ads, and angles to each company's emphasis.